**Q: I'm building a report on how our Zoom webinars went, covering attendees, connection quality and feedback. Which narrow Dashboard permission fits?**

The webinar-specific classic OAuth scope is `dashboard_webinars:read:admin`, described as "View all users' webinar information on Dashboard" in the reference that ships with the Zoom plugin for Claude (anthropics/knowledge-work-plugins). Its eight associated APIs are List webinars, Get webinar details, Get webinar participants, Get webinar participant QoS, List webinar participant QoS, List webinar participants QoS Summary, Get webinar sharing/recording details and Get post webinar feedback. QoS stands for quality of service. For your report, attendees come from Get webinar participants and feedback from Get post webinar feedback.